**Q: Traced Claude API call over plain HTTP from Python: what goes in the headers, and which `anthropic-version`?**

You write three headers yourself, and OpenTelemetry adds a fourth. The three are `x-api-key`, read from the `ANTHROPIC_API_KEY` environment variable, `anthropic-version` set to `2026-10-21`, and `content-type` set to `application/json`.

```python
import os

from opentelemetry.trace.propagation.tracecontext import TraceContextTextMapPropagator

headers = {
    "x-api-key": os.environ["ANTHROPIC_API_KEY"],
    "anthropic-version": "2026-10-21",
    "content-type": "application/json",
}
TraceContextTextMapPropagator().inject(headers)
```

The last line puts `traceparent` into the dict. It carries the trace context of the active span, which links the Claude API spans to your own OpenTelemetry trace when the request is made without the Anthropic SDK.